# Design note: servicing one work item with `handle_item()`

This note covers a Claude Managed Agents self-hosted environment, where tools run on our infrastructure and a worker takes jobs, called work items, from Anthropic's work queue. The SDK's `EnvironmentWorker` has two entry points with different duties.

`.run()` is the always-on loop. It polls, dispatches and executes tools until cancelled. The second entry point services a single work item that has already been claimed, and it does no polling. Its name follows the SDK language's casing: `.handle_item()`, `.handleItem()` or `.HandleItem()`.

Our design puts `handle_item()` inside a container started through `ant beta:worker poll --on-work`. There the method can be called with no arguments, because each value it needs has a fallback:

| Value | Fallback |
|---|---|
| Work ID | `ANTHROPIC_WORK_ID` |
| Environment ID | `ANTHROPIC_ENVIRONMENT_ID` |
| Session ID | `ANTHROPIC_SESSION_ID` |
| Key | the worker's own `environment_key`, then `ANTHROPIC_ENVIRONMENT_KEY` |
| Per-session secret | `ANTHROPIC_WORK_SECRET` |

The order for the key matters: a key set on the worker is used ahead of the environment variable. The key itself is the `sk-ant-oat01-...` value generated in the Console on the environment page.

We write no filter for work item types. The method ignores non-session work items and force-stops them on its own.

An early draft assumed one SDK call that would claim an item and then service it, named `run_one()`. That method does not exist on `EnvironmentWorker`. In the SDK, claiming belongs to `.run()` or to the mid-level poller.